**Is there a quick way in the Claude for Legal privacy plugin to find out whether a new feature needs an impact assessment at all, before writing one?**

Yes, that is the job of `/privacy-legal:use-case-triage [activity]` in the `privacy-legal` plugin. Describe the feature or processing activity:

```
/privacy-legal:use-case-triage "Marketing wants to use behavioral data for ad personalization"
```

The command classifies it as PROCEED, PIA REQUIRED, DPIA MANDATORY or STOP, where a PIA is a privacy impact assessment and a DPIA is a data protection impact assessment. The triage includes a policy conflict check and handoffs. Alongside the classification you get a conditions table, a lawful basis question, and an offer to start the PIA in the same conversation.